**Getting the controller onto EKS or another non-GKE cluster**

GKE supplies the Agent Sandbox controller as an add-on, but EKS and other clusters need it installed ahead of the `cma-sandboxes` Helm chart for Claude Managed Agents sandboxes. Check out anthropics/anthropic-cli at the tag that matches your sandboxes release, written `sandboxes-v<version>`. Then, with cluster administrator rights, do a one-time run of the script named `install-agent-sandbox.sh`:

```sh
sh sandboxes/kubernetes/install-agent-sandbox.sh --context CONTEXT
```